**What takes a thread out of `requires_action`? Full list, please.**

*Claude Managed Agents, async tools on.*

In this beta (header `managed-agents-2026-04-01`), a thread sits in `requires_action` when a call waits on you and nothing else can continue. Answering the last waiting call moves it to `running`.

Four inputs can move it sooner, while other calls still wait on you:

- an answer to just one of the calls
- an accepted message
- a message from inside the session, such as a subagent's reply
- an update that removes the tool of a waiting call

Treat `running` with care in those cases. It doesn't prove that every call was answered, and it doesn't promise agent output: the thread can go idle again with no response from the agent.